**Q: I figured the QuickDesign CLI would call a webhook on my machine when a video finishes. Where do I set the URL?**

There is no such setting. According to its README, the QuickDesign CLI is polling-only, with no inbound webhook into your laptop. The README says that video generations and Advantage+ batches (runs of 16 ad concepts) commonly take 5–15 minutes, and it gives three ways to handle them:

1. Block in the foreground with `--wait -o ./out.mp4`.
2. Fire and forget: start the job, keep the request id, and resume later.
3. Background the command and follow its log:

```bash
nohup quickdesign video generate ... --wait -o ./out.mp4 > job.log 2>&1 &
tail -f job.log
```